`onRecordPrivilegeChanged(bool bCanRec)` is a Zoom Meeting SDK callback on `IMeetingRecordingCtrlEvent` that fires when the user gains or loses the privilege to record. In the Windows example from the partner-built Zoom plugin, the listener class `MeetingRecordingCtrlEventListener` accepts an optional `std::function<void()>` in its constructor, stores it as `m_onPermissionGranted`, and calls it when `bCanRec` is true and a callback was supplied.

```cpp
void MeetingRecordingCtrlEventListener::onRecordPrivilegeChanged(bool bCanRec) {
    std::cout << "Recording privilege: " << (bCanRec ? "GRANTED" : "REVOKED") << std::endl;
    if (bCanRec && m_onPermissionGranted) {
        m_onPermissionGranted();
    }
}
```